An IT administrator at a logistics company gets a ticket: a planner saw a friend at another firm sketching flows with Claude on a shared board and can't find the same thing at work. The friend's firm is on a Team plan, and the logistics company is on Enterprise.

The feature is Claude Whiteboards, and the plan explains the difference. On Team plans it is on by default. On Enterprise plans it is off by default and stays off until it's turned on in Organization settings > Artifacts, so that is where the administrator goes.

Claude Whiteboards is a beta feature offered on Pro, Max, Ultra, Team, and Enterprise plans, and it works on web, Claude Desktop, and Claude Mobile. It isn't available in Claude for Teachers yet.